One command hangs forever and the next prints pages of progress lines: both happen in a podcast audio processing assistant that lets Claude run shell commands through the `bash_20250124` tool.

The Python bash handler in Anthropic's orchestration mode example for the Claude API bounds both time and size with two constants:

```python
BASH_TIMEOUT_SECONDS = 60
TOOL_RESULT_MAX_CHARS = 8000
```

Each command runs with the 60-second timeout. The handler joins stdout and stderr into one result and cuts it at 8000 characters, so that a runaway command can't flood the context window:

```python
output = (proc.stdout + proc.stderr).strip() or "(no output)"
if len(output) > TOOL_RESULT_MAX_CHARS:
    output = (
        output[:TOOL_RESULT_MAX_CHARS]
        + f"\n(truncated at {TOOL_RESULT_MAX_CHARS} chars)"
    )
```

Here `proc` is the result of `subprocess.run`. These limits don't restrict what a command may do. The handler has no sandbox, and commands run with the permissions of the process that launched it.